**Could a stranger stumble on my shared Claude chat?**

Slightly paranoid question! If I create a public link to a Claude chat, is there some browsable list of everyone's shared chats, or could a person just try URLs until they hit mine?

Neither route is open. Anthropic publishes no directory or sitemap of shared Claude chats, and every public link (Free, Pro, Max, and Ultra plans) is a long random string that can't be guessed.

What Anthropic can't control is where the link ends up. If you, or someone you sent it to, post it somewhere public, such as a forum, a social feed, or a blog, anyone who comes across it there can open the chat.